**Memo to a new Primary Owner: adding the KMS key on Claude Enterprise**

You asked what to expect on the day we turn on customer-managed encryption keys (CMEK), the feature that puts our Claude Enterprise data under a key we keep in AWS KMS. An Owner or Primary Owner does this step, so it may fall to you.

If you want to see how CMEK behaves first, do it in a separate organization. Adding a key can't be undone, and it turns off or changes some features for everyone in the organization. Our main organization therefore can't serve as a test bed. The key also can't be replaced later, and if it's deleted, Anthropic can't recover what it protects.

You may have watched a colleague set this up on Claude Platform, and the sequence is different here in two places.

The first is the checkbox confirming that you have read the CMEK documentation. Claude Platform shows it late, when a key is attached to a workspace, between **Save** and **Confirm**. You will meet it early, inside the **Add key** dialog, and you tick it before **Continue**.

The second is the check on the key. Your colleague clicked **Verify** and read **Connected** or **Connection failed**. For you the check comes after **Add**, and it can take up to 30 seconds. Click **Done** when **Encryption key configured.** appears. If you get **The encryption key couldn't be added.**, find the cause and try again.

From then on, the key protects newly written data. Have the note to our users drafted in advance, because they need to hear which features changed.